The `anthropic_beta_organization_webhook` resource of the Anthropic Terraform provider, which manages a webhook endpoint owned by the organization, needs an organization-level credential. Two conditions make the API return a 404. The first is that Anthropic has not enabled the feature for the organization. The second is that the `org:admin` token in use is tied to a workspace other than the default one.